**Q: The data my agent has to read sits behind a login. How does launch-your-agent get credentials to it, and what changes if my own customers end up using the agent?**

For inputs behind logins, the launch-your-agent skill uses Claude Managed Agents MCP servers together with vaults, which hold the credentials. The servers are declared in `mcp_servers[]`, and the vault setup goes in `LAUNCH.md`. A vault is created with `POST /v1/vaults` plus `/credentials`, and `vault_ids` are then passed when the session or deployment is created. These appear on the skill's overview page as the Connectors & vaults card. When people use the agent through the founder's own product, the skill points to a vault-per-user pattern.